A Claude API response that ends with `stop_reason: "max_tokens"` under adaptive thinking (`thinking: {type: "adaptive"}`) has used up the output limit that thinking and the reply text share. There are two remedies: choose a lower effort level through `output_config.effort`, or allow more output. The limit to increase is `max_tokens`, which Java and PHP spell `maxTokens` and C# and Go spell `MaxTokens`.